zoom-meeting-sdk-macos, a skill in the partner-built Zoom plugin for Claude, states its scope in its frontmatter description. It applies when Zoom meetings are embedded in a macOS app, and it names four areas: default or custom UI, PKCE plus SDK authentication, host start and join flows, and desktop meeting feature controllers.

```yaml
name: zoom-meeting-sdk-macos
description: |
  Zoom Meeting SDK for macOS native apps. Use when embedding Zoom meetings in macOS with
  default/custom UI, PKCE + SDK auth, host start/join flows, and desktop meeting feature controllers.
```